"If Claude calls one of our systems, can I tell who was behind it, and can I allow one tool on a server while blocking the rest?" Priyanka, an IT operations manager at a publishing house, puts this question to a colleague who is evaluating Idira Secure AI Agents, a Palo Alto Networks plugin in the Claude marketplace. The plugin routes Claude's access to MCP servers and databases through the Idira Identity Broker, and its listing makes three claims about every request. First, the request is tied to both the signed-in user and the agent. Second, it is checked against a deny-by-default policy, meaning it is refused unless the policy permits it, and that check goes down to the individual tool. Third, it is recorded in the audit log, which gives Priyanka a place to look afterward.